An IT manager sees that a monitoring subscription will roll over soon. He is happy with the vendor and assumes that doing nothing doesn't count as a decision.

The renewal-tracker skill in the commercial-legal plugin of Anthropic's claude-for-legal repository draws the line differently. It treats tracking a renewal date as research, and it treats acting on that date as a consequential legal step. Three things count as acting: sending a notice of non-renewal, letting an auto-renewal fire, and countersigning a renewal form. His plan to let the contract roll over is on that list.

The skill's reason is that the user is either committing to another term or terminating the relationship. Looking up deadlines needs no gate, but accepting or declining a renewal does: a user whose configured role is Non-lawyer is asked whether an attorney has reviewed the step.